**Q: What does the report from `/accessibility-review` look like?**

The accessibility-review skill in Anthropic's Design plugin defines a Markdown audit report against WCAG 2.1 AA. Near the top is a summary that counts the issues found and splits them into Critical, Major and Minor:

```markdown
### Summary
**Issues found:** [X] | **Critical:** [X] | **Major:** [X] | **Minor:** [X]
```

Four findings tables follow, one each for Perceivable, Operable, Understandable and Robust. Every row gives an issue's WCAG criterion, its severity and a recommended fix. The Perceivable table in the template looks like this:

```markdown
#### Perceivable
| # | Issue | WCAG Criterion | Severity | Recommendation |
|---|---|---|---|---|
| 1 | [Issue] | [1.4.3 Contrast] | 🔴 Critical | [Fix] |
```